An open-source maintainer receives pull requests from contributors he has never met and cannot inspect every change for security holes by hand. He wants each submission checked as soon as it arrives, with notes left where the contributor will see them. Anthropic's security review GitHub action for Claude Code does this once it has been configured. It triggers automatically on new pull requests, reviews the code changes for security vulnerabilities, and posts comments inline on the pull request (PR) with any concerns it finds, including recommendations for fixes. The maintainer does not start each review himself. After setup, following the step-by-step installation and configuration instructions in the documentation, opening a pull request is what sets the analysis off, and the findings appear on the PR itself.